"After completing a task that involves tool use, provide a quick summary of the work you've done." This one-sentence prompt gives you more visibility into what Claude did with its tools. It is useful because Claude's latest models, which are less verbose than previous models, might not write a verbal summary after a tool call and may move directly to the next action. Add the sentence to your prompt when you prefer a short account of the work over that default.